Someone new to the Claude API is extending a community-garden plot manager and wonders why ordinary requests carry no extra label, while the one that fetches plot records from a private server sends `anthropic-beta: mcp-client-2025-11-20`.

That label is a beta header. On the Claude API, beta headers give access to experimental features and new model capabilities before they become part of the standard API. Here the request uses MCP tunnels on Claude Platform, a research preview that connects a workspace to private Model Context Protocol (MCP) servers, and the Messages API requires such a header for it. In Python the value goes in the `betas` argument of `client.beta.messages.create`:

```python
betas=["mcp-client-2025-11-20"]
```

Either `mcp-client-2026-09-15` or `mcp-client-2026-11-21` can be sent instead. Whichever is chosen, MCP tunnels remain "as-is," with no uptime, support or continuity commitment.